# Review of a change plan: taking a seat tier away from one organization in Claude for government

A tenant administrator drafted this plan for the **Seats** page in the tenant admin portal. Licensing and Records are two organizations on the same billing account. Every seat belongs to a seat tier, and the plan uses the placeholder names Tier A and Tier B. All Tier A seats in the account's pool are allocated.

> 1. Raise Records on Tier A by 15 and save.
> 2. Set Tier A to 0 under Licensing, which holds 15 seats with 12 people seated, and save.
> 3. Ask Licensing's owners to tidy up afterward.

**The goal is sound.** An organization can place people on a pooled tier only while it holds seats there, so 0 does keep Licensing off Tier A.

**Step 1 is too early.** When a pool has no seats left, a move between organizations needs the reduction saved first and the increase second.

**Step 2 will be rejected.** A tier can't be reduced below the number of people seated on it in that organization, and 0 is below 12. Owners have to take people off the tier beforehand.

**Step 3 belongs near the start,** and those 12 people need seats to move to.

Revised plan:

1. Give Licensing enough seats on Tier B.
2. Have Licensing's owners move their group mappings, the **New members start here** mark, and everyone still on Tier A to Tier B.
3. Set Tier A to 0 under Licensing and click its **Save**.
4. Raise Records on Tier A by 15 and click its **Save**.